**Bumped the Java SDK to 2.59.0, and beta file responses look different. Bug?**

*We call the Claude Files API via `client.beta().files()`.*

That is intended. From Java 2.59.0 onward, the beta Files namespace stops sending the `files-api-2025-04-14` header and returns the same shapes as the stable `client.files()` namespace, under type names prefixed with `Beta`. Each Anthropic SDK made this change at a specific release:

| SDK | Changed in |
| --- | --- |
| Python | 1.2.0 |
| TypeScript | 0.122.0 |
| C# | 12.44.0 |
| Go | 1.68.0 |
| Java | 2.59.0 |
| PHP | 0.45.0 |
| Ruby | 1.67.0 |
| Rust | 0.1.0 |

Rust 0.1.0 is that SDK's first release, so its beta namespace has behaved this way from the start.